**I remember workspace throttling on Claude models being requests per minute and nothing else. Can I cap output tokens separately?**

Yes. For a rate limit group whose `group.type` is `model_group`, the Set Workspace Rate Limits endpoint of the Rate Limits API can set a request limit, `requests_per_minute`; four per-minute token limits, `input_tokens_per_minute`, `output_tokens_per_minute`, `input_tokens_per_minute_cache_aware`, and `tokens_per_minute`; and a daily token limit, `tokens_per_day`. In Python, with an Admin API key:

```python
import anthropic

client = anthropic.Anthropic()

client.organization.workspaces.rate_limits.update(
    "rlt_01NwFawrTvAijwqn8AjKVBPS",
    workspace_id="wrkspc_01JwQvzr7rXLA5AGx3HKfFUJ",
    limits=[{"type": "output_tokens_per_minute", "value": 200000}],
)
```

Replace both IDs with your own. Limiter types that the request doesn't name keep their current values. Setting workspace rate limits is not available on Claude Platform on AWS.